**What does `outputConfig(Class<T>)` do with the class I hand it? Claude Java SDK.**

Two things. First, the Claude Java SDK derives a JSON schema from that class for structured outputs, the feature that has Claude return JSON matching a schema. Generation is automatic, and it is done to align with the subset of JSON Schema that structured outputs support. Second, the same method runs a validation check on the schema it derived.

A class as small as this one can be the source of the schema:

```java
static class BookList {
    public List<String> books;
}
```

You pass it as `BookList.class` on `MessageCreateParams.builder()`. The check is local, meaning no request is sent for it, and it rejects unsupported constraints instead of rewriting them.